The Tier 2 flexible fallback parser in Anthropic's instrument-data-to-allotrope skill (bio-research plugin) is for instruments that the allotropy library doesn't support. It relies on three techniques: column name fuzzy matching, unit extraction from headers, and metadata extraction from file structure. Its output is a simplified Allotrope Simple Model (ASM) structure. It does not generate a `calculated-data-aggregate-document`, the ASM part that holds derived values, and it does not include full traceability.